**Stop hooks in multi-agent-swarm and ralph-loop**

multi-agent-swarm and ralph-loop both rely on a Stop hook, the plugin-dev plugin-settings reference notes, but for different ends. multi-agent-swarm uses its Stop hook to send notifications, while ralph-loop uses its Stop hook for loop control. Their `.local.md` settings files also change and disappear differently. In multi-agent-swarm, the PR number and status get updated, and the file is deleted manually or on completion. In ralph-loop, an iteration counter is what changes, and the file is deleted when the loop exits.